The lockfile of `ant apply`, `claude-lock.json` by default, is tied to one organization and one workspace. When the credentials resolve anywhere else, the `ant` CLI refuses to apply your Claude API resource files, so each organization or workspace needs a lockfile of its own. The command normally finds the file by searching upward from the current directory. Passing `--lock-file <path>` replaces that search with the path you give.